**Putting SSO and policy in front of Claude Code**

Administrators who want single sign-on (SSO) and policy to sit in front of Claude Code can run a self-hosted server for that purpose, called the Claude apps gateway. The server is launched from the Claude Code command line, and the launch needs a `gateway.yaml` file whose location is passed through the mandatory `--config` option. The command that starts it is `claude gateway`:

```bash
claude gateway --config gateway.yaml
```